**`api-key` header on Microsoft Foundry**

`api-key` is the header that authenticates the Microsoft Foundry example of the beta Create a Message endpoint (Messages API), and its value comes from `$ANTHROPIC_FOUNDRY_API_KEY`. The request also carries the `anthropic-version` header and names the model in the JSON body.

```bash
curl https://$ANTHROPIC_FOUNDRY_RESOURCE.services.ai.azure.com/anthropic/v1/messages \
    -H 'Content-Type: application/json' \
    -H 'anthropic-version: 2026-10-21' \
    -H "api-key: $ANTHROPIC_FOUNDRY_API_KEY" \
    --max-time 600 \
    -d '{
          "max_tokens": 1024,
          "messages": [{"content": "Hello, world", "role": "user"}],
          "model": "claude-opus-5-5"
        }'
```